**Q: How is Claude supposed to handle negative amounts from a payment processor during reconciliation?**

The month-end-prep skill in Anthropic's small-business plugin gives Claude three instructions. First, separate inflows (positive amounts) from outflows (negative amounts) before reconciling. Second, match negative processor amounts against QuickBooks credit memos or refund transactions, not against deposits. Third, flag an unmatched negative only if no credit memo exists in QuickBooks. The rules exist because a PayPal refund appears as a negative transaction in the settlement report, and looking for a deposit to match it would turn a legitimate refund into a reported problem.